**Q: I compare `local_command` to `"/reload-plugins"` in the TypeScript Agent SDK and it never matches. I figured it echoes whatever the user typed?**

It doesn't echo the input. `local_command` appears on the success `SDKResultMessage` of a turn that a command completed without entering the agent loop, and it requires Agent SDK v0.3.268 or later. The name is folded to lowercase letters and underscores, so `/reload-plugins` reports `reload_plugins`.

Some commands report a category in place of their own name. A command that an MCP server provides reports `mcp`, and so does the built-in `/mcp`. A command that you defined yourself reports `custom`, so the field can't tell two of your own commands apart.

```typescript
if (message.type === "result" && message.subtype === "success") {
  if (message.local_command === "reload_plugins") console.log("/reload-plugins ran");
  if (message.local_command === "custom") console.log("a custom command ran");
}
```